**Owner, Marketplace, Approval and Scanning conditions for Claude Tag plugins**

Four of the conditions for adding a plugin to a Bundle in the Claude Tag API (beta, Claude Enterprise organizations only) are these:

* **Owner:** Your organization owns it or Anthropic publishes it; a member's own plugin is ineligible.
* **Marketplace:** For a plugin from an Anthropic-published marketplace, your organization hasn't hidden that marketplace.
* **Approval:** Some plugins from Anthropic's marketplaces first need the marketplace added or the plugin approved in claude.ai.
* **Scanning:** Content scanning isn't withholding it.

Failing any of them returns `400` with `plugin_not_available`.